The `hooks` and `mcpServers` fields in the `plugin.json` manifest of enterprise-devops, the sample Claude Code plugin in the plugin-structure skill's advanced example (plugin-dev plugin, anthropics/claude-plugins-official), each hold a single string path to a separate configuration file. Like the entries in that manifest's `commands` and `agents` arrays, both paths are relative and begin with `./`.

```json
"hooks": "./hooks/hooks.json",
"mcpServers": "./.mcp.json"
```